A product marketer at a software firm, Kenji, needs two pieces on the same feature: a technical brief for engineers and an upbeat social post. He worries that enforcing one brand style will make both read identically.

The `/brand-voice:enforce-voice` command in Tribe AI's Brand Voice plugin for Claude Cowork separates what stays fixed from what moves. Voice constants are expressed as "We Are / We Are Not" statements, and Claude is told to apply them. Tone is treated differently: the command has Claude flex it for context in three respects, which are formality, energy and technical depth.

For Kenji, both pieces are written under the same "We Are / We Are Not" statements. The brief and the post can still differ in how formal, how energetic and how technical they are.